Keeping an agent's cost low in Claude Managed Agents is a reason to leave one multi-agent feature off, and having a simple job is another. That feature is dynamic workflows, in which more than one agent works on a job. Tokens are consumed by each agent taking part in a run, so a session with dynamic workflows enabled needs a budget.